**Where can work continue while a tool call is still running?**

Two Claude Platform products gained that ability on the same date, December 9, 2026: the Messages API and, in beta, Claude Managed Agents. A developer building on Managed Agents opted in at session creation by giving `async_tools` the value `{"type": "enabled"}`. Doing so alters the way the client has to respond to tool calls, so client code should be reviewed first. Under either product, the capability was called async tools.